**Saved-search tools in Harmonic for Claude**

Harmonic's Claude marketplace listing gives access to saved searches through seven tools. One is `list_saved_searches`. The other six form three pairs, for companies, people and investors, and each pair has one tool ending in `_results` and one ending in `_net_new`:

```
get_saved_search_companies_results
get_saved_search_companies_net_new
get_saved_search_people_results
get_saved_search_people_net_new
get_saved_search_investors_results
get_saved_search_investors_net_new
```